A tester at a software company notices that Claude Desktop seems to know her organization's name the moment it opens, before it could have fetched anything. She asks the administrator where that comes from.

The company delivers settings through the Enterprise Admin Console, and the app downloads its configuration from `api.anthropic.com` at every launch. From Claude Desktop 2.7032.0, each device also keeps a copy of part of the last configuration that it downloaded. At the next launch, the app applies this copy before it has downloaded the current configuration. The copy is partial: it holds items such as the organization's ID and name and some restrictions. Because it reflects the last download, it can predate an administrator's latest change. Signing out of Claude Desktop deletes the copy from the device.